Andre runs IT for a regional bookstore chain whose logins live with a hosted identity provider that serves many other companies. His catalog server is meant for the chain's staff only, and he wonders whether a token from another company's account at the same provider could get in.

His server is an OAuth-protected MCP server, and it should accept only one issuer. The issuer is the authorization server that created the token, named in a JWT's `iss` claim. Tokens from other issuers or from other tenants should be rejected. In the MCP authorization guide's example servers, `iss` must be exactly the same as the configured `ISSUER`.

The exception is a server that is meant to be multi-tenant. Andre's serves one organization, so the single-issuer rule applies.